**Q: A teammate told me the part of On-Call Kit setup where Claude questions you is short, something like a quarter of an hour. Is that accurate?**

A: That matches the README for Anthropic's On-Call Kit (anthropics/oncall-kit), which puts Phase 2 (Interview) at about 15 minutes. The questions are limited to what only a human can answer because it can't be mined from past incidents: paging thresholds, severity norms, routing, deploy windows, escalation owners, escalation timeout and fallback, and alert-rule install mode. For the paging thresholds, suggested values mined from your alert history come with the question. The output is a completed `ONCALL.md`, the team's policy file, and the gate is a human signing off that policy.